**Following background subagents in Claude Code traces**

Someone reading an OpenTelemetry (OTEL) trace from Claude Code may want to see which Agent tool call launched a given background subagent. Claude Code 2.1.145 (May 19, 2026) corrected trace parenting so that a background subagent's spans sat beneath the dispatching Agent tool span. In the same version, `claude_code.tool` spans gained two new attributes, named `agent_id` and `parent_agent_id`.